A `SearchResultBlockParam` joins the other blocks of a message in the same `List<ContentBlockParam>` when you use the Claude API C# SDK. `Source` and `Title` are strings, `Content` is a bracketed list of items with `Text`, and `Citations = new() { Enabled = true }` makes the result citable.

```csharp
new SearchResultBlockParam
{
    Source = "https://docs.example.com/api",
    Title = "API Reference",
    Content = [new() { Text = "Rate limit: 1000 requests per hour." }],
    Citations = new() { Enabled = true },
},
```